Adjacent families, as the `/ip-legal:clearance` skill in Anthropic's claude-for-legal repository defines them, are category-conventional substitutes that a reasonable competitor would consider when the direct mark is unavailable. The skill illustrates the idea with `NEXUS HOME` in the smart-home hub space and shows four kinds. Category synonyms include `HUB`, `NEST` and `LINK`. Assistant-style names in the same product category include `ALEXA` and `ECHO`. Variants of the component word HOME include `HOUSE` and `ABODE`. Phonetic twins on the root include `NEXIS` and `NEXXUS`.